**Q: JSON can't call `process.env`, so I assumed I'd have to paste my token straight into `.mcp.json` for the Claude Agent SDK. Is there a way around that?**

Yes. A reference such as `${API_KEY}` in `.mcp.json` expands to that environment variable's value at runtime, so the file holds only the variable name. The syntax works in both `env` and `headers` of an entry under `"mcpServers"`:

```json
{
  "mcpServers": {
    "api-server": {
      "command": "npx",
      "args": ["-y", "<MCP_SERVER_PACKAGE>"],
      "env": {
        "API_KEY": "${API_KEY}"
      }
    },
    "secure-api": {
      "type": "http",
      "url": "https://api.example.com/mcp",
      "headers": {
        "Authorization": "Bearer ${API_TOKEN}"
      }
    }
  }
}
```

The first MCP server, started by a command, receives its key through `env`. The second, reached by URL, gets a bearer token in its `Authorization` header. The SDK loads `.mcp.json` through the `settingSources` option.